**A saved key stops working after a laptop swap**

A field technician copies an employee's Claude Desktop data from an old laptop to a new one. The company uses a third-party (3P) deployment, and the provider API key was saved in Setup. On the new machine the key has to be supplied again, although the data was copied whole.

Encryption is the reason. For 3P deployments, Claude Desktop v4.4212.0 (2026-10-29) changed provider API keys saved in Setup to be encrypted where the computer has secure storage. Keys saved earlier were encrypted at the next launch.

The key must be entered again in two cases: after a move of the app's data to another computer or account, and after a rollback below version 4.29, because versions below 4.29 cannot read the encrypted keys. The technician enters the provider key again in Setup on the new laptop.